Hana runs sales operations at a logistics startup. Before rolling out a new assistant workflow to her reps, she wants to know which set of instructions actually governs how their weekly meeting prep gets built.

In the partner-built Common Room plugin, found in Anthropic's knowledge-work-plugins GitHub repository, the weekly-brief command (`commands/weekly-brief.md`) points Claude to a skill. The plugin equips Claude with ten skills covering common rep workflows, and the command names the one to use:

```
Follow the weekly-prep-brief skill:
```

Four numbered steps come after that line: pull external meetings from the calendar, ask the user for them if no calendar connector exists, research accounts and attendees, and compile the briefing. Hana should therefore look at the weekly-prep-brief skill alongside the command file, since the command tells Claude to follow that skill when building the briefing.